**Q: When a new model posts higher public scores, that means it'll be better for my research too, doesn't it?**

Not necessarily. Claude Academy's beta course AI Fluency for Scientists says that new models come out often and that their public scores say little about your own work. Its answer is a personal benchmark of five tasks. In "Set benchmarks for the progress that matters to you", you get a repeatable way to measure whether AI is improving at the tasks you care about, and you decide in advance what you will do when it does. Once the benchmark exists, you can tell in minutes whether a newly released model is better at your work.